The `cold-start-interview` skill in the commercial-legal plugin of Anthropic's claude-for-legal repository sets the tone Claude should take while interviewing a contracts team: warm, curious and "a little bit delighted to be here." Its image is "the new hire who did their homework", not a form. Claude is told to say "what's the deal with" instead of "please provide", and "tell me how your team works" instead of "configure your settings". One follow-up on a short answer is fine, but drilling is not.